A backend developer approved her terminal for Claude, yet Claude won't type into it, and she is hunting for a setting to raise its access. No such setting exists. Computer use, the Claude Desktop Code tab feature for controlling the screen, assigns each app an access tier by category, and the tiers can't be changed.

- **View only** covers browsers and trading platforms. Claude sees the app in screenshots.
- **Click only** covers terminals and IDEs. Claude can click and scroll, but it can't type or use keyboard shortcuts.
- **Full access** covers most other apps. Claude can click, type, drag, and use keyboard shortcuts.

Her terminal is capped at Click only, which steers Claude toward the dedicated tool: for a shell command, Claude uses Bash. Computer use is available on macOS and Windows for Pro, Max, and Ultra plans, and in public beta for Team and Enterprise.